The field `stop_reason` lives in a different place depending on how a Claude Messages API reply is delivered. A non-streaming response has it at the top level, where tool-use loops read it. A streamed response nests it under `delta` in the `message_delta` event, with a value such as `"end_turn"`. Both locations appear below, with `$response` holding a captured non-streaming body.

```bash
echo "$response" | jq -r '.stop_reason'
```

```
event: message_delta
data: {"type":"message_delta","delta":{"stop_reason":"end_turn"},"usage":{"output_tokens":12}}
```